A software architect is sketching how a scheduled job will talk to Zoom and needs to decide where the access token lives between runs. The Zoom plugin for Claude, in its guide "Backend Automation with Server-to-Server OAuth", lays out three layers in order. At the top is a cron job or backend service, the code that does the work. Below it sits a token cache held in Redis. At the bottom are the Zoom APIs, reached with account-wide access. The service therefore gets its token by way of the Redis cache and then makes its Zoom API calls. In the guide's example code, the function `getZoomToken()` fills this middle role: it reads the cached token if one is there and asks Zoom for a new one only when the cache is empty.